An energy-monitoring company writes its backend in Java, and its reporting agent must call one meter-data API and use one in-house tool server. The developer wants a single place to name those two destinations.

That place is the `allowed_hosts` setting of a `limited` Claude Managed Agents (beta) cloud environment. The Java and PHP SDKs spell it `allowedHosts`, while C# and Go use `AllowedHosts`. Each host on the list becomes reachable by code in the sandbox for any request, with Go's module services as the exception.

The list should hold just the hosts the agent needs. That includes the host of each MCP server you operate or trust, so the in-house tool server, which is an MCP server, goes on it beside the meter API. Since any request is permitted, listing the MCP host also exposes it to scripts the agent runs.